Cancellation race conditions in the Model Context Protocol (MCP), specification version 2026-07-28, come from network latency. A `notifications/cancelled` message can reach the server after processing has completed, and possibly after the response has already been sent. Client and server alike MUST handle these races gracefully. On the client side there is a specific recommendation: any response to the cancelled request that arrives afterward SHOULD be ignored.